**Comparison: Two Ways a Single Playbook Position Falls Short**

A playbook records a legal team's standard contract positions. The saas-msa-review skill in Anthropic's claude-for-legal repository (Commercial Counsel plugin) identifies two places where one blanket position is too coarse for a SaaS review, and it tells Claude how to respond to each.

| | Liability cap | Governing law |
|---|---|---|
| The coarse position | One "standard position" field | One governing-law preference applied globally |
| Why it falls short | The amount is the least important part of the cap | Enforceability varies materially |
| The skill's procedure | A four-step decision procedure | A jurisdiction delta check against the contract's actual governing law |
| Claude's note to the team | Consider splitting the position | A conflict flag tagged `[jurisdiction — verify]` |

On liability, the four steps examine direct versus indirect or consequential damages, the cap base, how the cap interacts with carveouts, and the playbook position per dimension. The last step presumes that the team's practice profile has four entries: a direct cap expressed as a multiple of fees, a stance on indirect damages (excluded, capped or uncapped), a list of carveouts acceptable above the cap, and the cap base definition that the team will accept. If only one field exists, the suggested note reads: "Your playbook has a single cap position — consider splitting into direct/indirect/carveouts/base for more precise review."

On governing law, the flag is raised when a preferred term is unenforceable, restricted or subject to statutory override under the contract's law. Non-solicits and non-competes show the spread. The skill lists them as enforceable with limitations in most places it groups as "elsewhere," restricted in many EU jurisdictions, and unenforceable in California under Bus. & Prof. Code §16600, with the item marked for verification.